# Decision guide: matching Claude products to work in a financial firm

Anthropic's guide "Claude for the financial industry" says that financial services organizations use Claude for research, deal work, analysis, claims, model reviews, reporting and more. It also says that most firms run more than one Claude product, so the practical question is which product fits which kind of work.

| If the work is | The product that Anthropic pairs with it |
|---|---|
| Chat and research | Claude |
| Project-level work across files and apps | Claude Cowork |
| The work of quantitative and engineering teams | Claude Code |
| Hours spent in Excel, PowerPoint and Word | Claude for Microsoft 365 |
| Building and deploying custom applications on Claude | The Claude Platform and Claude Managed Agents |

**Choosing by role.** Anthropic describes what three of these products have done for the people who use them. Claude, it says, has changed how teams get answers, and Claude Code has transformed how engineers build software. Claude Cowork has brought "that same execution power" to analysts and operators, the people whose work revolves around documents and data. An analyst with a project spread over several files and apps would therefore look to Claude Cowork, while an engineer on a quantitative team would look to Claude Code.

**Going further.** A firm that needs more detail before deciding will find each product covered in turn in the guide, along with customer examples from across the financial industry and tips on rolling out Claude inside a firm.